**Troubleshooting coi-serviceworker**

coi-serviceworker is the script that the Zoom plugin's guide uses to enable SharedArrayBuffer for the Zoom Meeting SDK Web on hosts that don't allow custom headers. If the method fails, the guide gives the cause as a service worker that is not registered or not at the root. Its fix is to ensure that `coi-serviceworker.js` is in the root directory, check registration in DevTools > Application > Service Workers, and try a hard refresh (Ctrl+Shift+R).